**Q: Expansion plan's done, tasks are getting finished. How do I update the employment-legal tracker?**

Run the update command with the country name:

```
/employment-legal:expansion-update [country]
```

The markdown plan produced by the international-expansion skill, part of the employment-legal plugin in Anthropic's claude-for-legal repository, ends with this instruction, telling the user to run the command to update status as items close. It comes right after the plan's open items table.

The items themselves live in the YAML tracker at `~/.claude/plugins/config/claude-for-legal/employment-legal/expansion-[country-slug].yaml`, which persists across sessions. There, each item's `status` is one of open, in-progress, done or blocked. `/expansion-update` is one of the two commands that load the skill, the other being `/expansion-kickoff`.